**Worked example: recording a vendor matter and comparing it with others**

A private-practice lawyer uses the matter-workspace skill of the commercial-legal plugin, from the anthropics/claude-for-legal repository on GitHub, to open a matter with the slug `acme-msa-2026`. The skill writes `matter.md`, which describes the matter, and seeds `history.md`, which logs its events.

**Matter type.** The template offers vendor MSA, customer agreement, NDA, SaaS subscription, amendment, renewal or other. This matter is recorded as a vendor MSA, with the one-line rationale that the template asks for.

**Key facts.** Between 2 and 5 sentences cover the subject of the matter, the stakeholders, the stakes and whatever separates it from the default playbook, the practice's standard positions.

**Overrides.** Suppose the client wants a longer LoL (limitation of liability) cap than the house position. That belongs under "Matter-specific overrides", and the template's own sample wording fits:

```markdown
- "LoL cap: client requires 24 months, not house standard 12."
```

Such a deviation from the practice-level playbook holds for `acme-msa-2026` only. The template's other two samples deal with tone toward the counterparty and governing law.

**History.** The log begins with a dated "Matter opened" entry, which notes that intake was completed, the slug and the active status. Initial context worth keeping beyond matter.md goes there too, on the pattern "Opened in response to inbound MSA draft from [counterparty]." The log is append-only, and newer entries sit above older ones.

**The comparison.** Later the lawyer asks to "compare our position on liability caps across the last five vendor matters". A skill may read other matter folders for this only if the `Cross-matter context:` flag in the practice-level CLAUDE.md is `on` and the user has explicitly asked. Without such a request, only the active matter is loaded, even with the flag `on`.